**Q: Claude tool use on Bedrock: one call or several? What's the sequence?**

Several. Tool use, the feature that lets Claude reach external data, involves multiple back-and-forth communications between your server and Claude. The flow has four steps:

1. **Initial request:** your server sends Claude a question along with instructions on how to get extra data.
2. **Tool request:** Claude analyzes the question and asks for the specific external data it needs.
3. **Data retrieval:** your server runs code to fetch the requested information.
4. **Final response:** Claude uses the external data to give a complete, informed answer.

Design your application around this exchange between the two sides, because your server has work to do in the middle of it.